Anthropic signs the deliveries it sends to a Claude API organization webhook endpoint (a beta feature) using a secret that starts with `whsec_`. A developer who creates an endpoint with `POST /v1/organizations/webhooks` and discards the response cannot fetch that value later by reading the endpoint, because no other response contains it. The value must be saved on receipt, and the way to get a replacement is to regenerate the signing secret. In the creation response, it appears in the field named `signing_secret`.